Before each forecast meeting, a revenue operations analyst at a manufacturing firm finds deals listed at stages they left weeks ago. Anthropic's business development team keeps Salesforce current with a pipeline scanner skill, described by rep John Albert in an August 7, 2026 article. The skill reads the team's internal guidance on opportunity stages and checks it against what is actually happening in Gmail and Gong. Albert's example: if the team has met a customer and moved on to pricing questions, the opportunity should probably progress a stage. In this skill, Claude proposes each Salesforce update with the evidence behind it and waits for the rep's approval. When Albert edits or rejects a proposal, it records the reason why, so it doesn't repeat the mistake.